An empty notes location gives Claude Fable 5 nothing to consult, even when a history of earlier sessions already exists. That history can be turned into the first set of notes. The developer asks Claude Fable 5 to look back over the previous sessions, to have subagents pick out the core themes and lessons, to save them in a location the prompt names, and to refer to that location from then on. This step is known as bootstrapping the memory system.